During code review at a legal-software vendor, someone notices that the setup instructions for its document-discovery product tell Claude Enterprise customers to tick every permission when making a key. The product only reads chats and files.

One of those permissions deserves removal. On a Compliance Access Key, the credential for Claude's Compliance API, the `delete:compliance_user_data` scope grants deleting user chats, files, projects and code artifacts, and the deletion is permanent. An eDiscovery tool that reads chats and files but never deletes them does not need it.

The corrected instructions ask the customer's primary owner or organization owner to select `read:compliance_user_data`, which covers reading chats and files, and to leave `delete:compliance_user_data` unselected. The delete scope belongs only on a key whose job is removing content. A workflow that both reads and deletes should hold two keys with separate scopes.